**Questions and Answers: Docs and Notes in the Jetpost Plugin for Claude**

*What kind of document can Jetpost produce from a chat?*
Jetpost, a plugin listed in the Claude marketplace, can turn a conversation into a formatted doc. Its listing mentions tables, checklists and collapsible sections as elements of such a doc.

*How do other people get to the doc?*
The user can share a link to it or invite people to comment.

*Who decides what those people can do?*
Jetpost has workspaces and permissions. Users organize their notes by team and control who is able to view, comment or edit.

*Can a reader tell human writing from agent writing?*
Jetpost shows who wrote what. The author may be the user, a teammate or an agent.

*Which listed tools refer to notes and comments?*
The listing includes `create_note`, `get_note`, `edit_note`, `append_to_note` and `mark_notes`, and it includes `add_comment` for comments.

*Are there tools whose names refer to activity or changes?*
There are two, `list_activity` and `list_changes`.

*Which tools mention components, applets or a UI spec?*
The component names are `add_components`, `get_note_components` and `move_component`. The applet names are `add_applet`, `edit_applet` and `get_applet`. One further tool, `get_ui_spec`, names a UI spec.